**Symptom guide for operators: credentials, roles and console labels when pausing a self-hosted agent**

These entries apply to pausing an agent on a self-hosted Claude Managed Agents server. A pause interrupts the agent's running sessions and blocks new work.

**The server refuses the server API key.**
Single sign-on settings on the server can reject the key. Use a single sign-on token instead. It must belong to an administrator or to the agent's creator.

**You don't have a token.**
Run the terminal login command with `-print-env` added, and it prints one. Pass it the server's `https://` address, or a port forward to `127.0.0.1`. If you still can't get a token, or the server has no single sign-on, the server API key is the substitute, subject to the refusal described above.

**You have a token, but the terminal still holds the key.**
In the terminal that points at your server, unset `ANTHROPIC_API_KEY` and assign the token to `ANTHROPIC_AUTH_TOKEN`.

**You created the agent and can't lift its pause.**
With the built-in roles, a pause that an administrator set needs an administrator to lift it. A pause sent with the server API key falls into this group, because the key counts as an administrator. The same can happen to a pause that you set yourself as a non-administrator: when an administrator pauses the agent on top of yours, the pause becomes theirs.

**The agent is labeled Paused, yet its sessions are labeled Idle.**
The console on your server can display the sessions as **Idle** while the agent shows **Pausing…** or **Paused**. The **Idle** label does not mean that the pause failed.